**Letter to the maintainer of a wrapper library built on the Anthropic C# SDK**

Hi Priya,

You mentioned that while browsing `anthropics/anthropic-sdk-csharp`, the GitHub repository of the Anthropic C# SDK, you found a public helper that would save your wrapper some code, and that no documentation describes it. Before your library depends on it, consider how the SDK ships. Your users receive it from NuGet as the package called `Anthropic`, and they will pick up minor releases of that package over time.

The SDK's policy allows two sorts of backward-incompatible change to arrive in a minor release. One is a change to library internals that are technically public yet not intended or documented for external use. The other is a change that isn't expected to impact the vast majority of users in practice. A helper that is visible in the code but undocumented and not meant for outside callers belongs to the first sort. It can change incompatibly with no new major version, and a wrapper that calls it could stop working after a minor upgrade.

I'd build on the documented surface instead, such as this call, where `parameters` is a `MessageCreateParams`:

```csharp
AnthropicClient client = new();
var message = await client.Messages.Create(parameters);
```

None of this means the package is careless. Backward compatibility is taken seriously, and a smooth upgrade that developers can rely on is the declared aim. The two exceptions mark where that aim stops short of a guarantee, and your helper looks like it falls inside one of them.

Best,
Tomas